Late in a debugging session, a QA tester named Hannah fumbled the spelling of a slash command in Claude Code. The command she wanted was right there in the list, so she pressed `Enter` and got "Unknown command". She assumed the command was broken.

Claude Code was behaving as designed. After a typo, the `/` command menu highlights nothing. Close matches remain listed, but none is selected, so `Enter` submits the misspelled text exactly as typed, and Claude Code reports it as unknown.

To recover without retyping, Hannah can pick one of the close matches with `Tab` or the arrow keys. The sign to watch for is the missing highlight: a command that merely appears in the list will not run on `Enter` after a typo.